A customer has asked Mei, a support agent, how the company's app handles a failed upload. She doesn't read code, and the engineers are busy. She would like to ask Claude in her support team's Slack channel, but an engineer worries that a casual question could end with edits to the repository.

Read-only GitHub access for Claude Tag, announced by Anthropic on December 7, 2026, suits this case. Once an admin on a Team or Enterprise plan has set the repository to Read-only, people in Slack, for example in a support or sales channel, can ask Claude how the code works. Mei can ask about the upload logic there. Claude can't push changes or open pull requests unless another grant allows it, so the engineer's worry is answered only as long as no other grant gives Claude those permissions.